**I installed a Claude for Legal plugin in Claude Code and I assumed it would work straight away. Isn't restarting optional?**

It isn't. Once the marketplace is added, a Claude for Legal plugin is installed with `/plugin install <plugin>@claude-for-legal`, for example:

```
/plugin install privacy-legal@claude-for-legal
```

After that you have to close Claude Code and reopen it. The repository's QUICKSTART.md says plainly that this step "is not optional" because the plugin isn't live until you restart. A "Command not found" error after installing means the restart was skipped, and restarting Claude Code is the fix.